**Q: My Claude Approvals classifier got one PR wrong in the eval. Do I have to merge a fix before retesting? And reruns are free, since only code review evals cost usage, aren't they?**

Neither is the case. To fix a wrong answer, edit the classifier's files in your working tree and run the eval again in Claude Code, with no merge needed. For a classifier named `change_risk`, the command is:

```text
/eval-builder classifier change_risk
```

Reruns aren't free. Classifier evals count toward your usage, just as `/code-review` evals do.

The classifier's `outputs` key has to use `criteria` or `ordinal` types to be tested this way. `/eval-builder` is in public beta, works with a Claude subscription but not API keys, and requires Claude Code v2.1.346 or later.